**Decision guide: choosing a control for Claude's adaptive thinking**

Under adaptive thinking on Claude Platform, Claude decides per request whether and how much to reason. Several controls influence that decision, and they are best considered in order.

**Do you need to change anything?** The default follows the request and the model's default effort. Leave it until your tests say otherwise. Four situations justify a change: lengthy reasoning on requests that had no need for it, quick and shallow replies to requests that deserved care, a conversation in which just a few turns are hard, and a model that skips thinking unless told to think.

**Is the overall amount wrong?** Set effort first, since it is the main control over how often and how deeply Claude thinks.

| If you want | Choose |
| --- | --- |
| The least possible thinking, skipped where speed matters most | `low` |
| Moderate thinking, possibly none on routine questions | `medium` |
| Thinking on most requests that benefit, in depth on complex ones | `high` |
| Readier, deeper thinking than `high`, for long exploration | `xhigh` |
| The readiest and deepest thinking, bounded in length only by `max_tokens` | `max` |

None of the five levels promises that a thinking block will appear.

**Does the right depth change midway through a cached conversation?** Use per-message effort.

**Is the amount still off at your chosen level?** Add a line to the system prompt, which takes effect on every turn.

**Is just one turn different?** Close that user message with `Please think hard before responding.` or `Answer directly without deliberating.` The cached prompt is left unchanged.